A Windows administrator with Git Bash installed prefers PowerShell, so he starts Claude Code with `--disallowedTools Bash`, expecting Claude to use PowerShell. Instead, Claude has no shell to run commands in.

On Windows with Git Bash installed, removing the whole Bash tool also turns off Claude Code's PowerShell tool, so the session starts with no shell tool. A bare `Bash` or `Bash(*)` deny rule in a settings file has the same effect. In non-interactive mode with text output, Claude Code prints this on stderr at startup:

```text
Denying Bash also turns off the PowerShell tool, so Claude has neither. To use PowerShell, set CLAUDE_CODE_USE_POWERSHELL_TOOL=1.
```

An interactive session, from v2.1.305, writes the warning only to the debug log, which is why he saw no explanation on screen.